`oss-review`, the license compliance skill in Anthropic's `ip-legal` plugin (claude-for-legal repository), describes its output as a first-pass classification. It explains that copyleft analysis depends on the deployment model, the degree of linking, the jurisdiction, and sometimes on legal questions not tested in court, notably AGPL's "interacts over a network" and GPL-3.0's patent clause. Anything classified as strong copyleft or license-unknown goes to an attorney before the dependency ships or the code is released. In the skill's words, "The skill reports what it found; the lawyer decides what to do."